A coding bootcamp names every student-project repository in the list that Claude uses for its mentors' Slack channel. With 998 entries in place, adding a new cohort of 20 fails.

The Claude Tag API (beta, Claude Enterprise organizations only) caps a Bundle's repository list at 1,000 distinct entries whenever an update adds to it. A Bundle is the instructions and access attached to Slack channels or workspaces. Going over returns `400` with `repository_limit_exceeded`.

The bootcamp can drop graduated cohorts in the same request, or replace individual names with an entry such as `acme/*`, which counts as one. A write access list can't contain both `owner/*` and a repository of that owner.

Lists built in claude.ai may already exceed 1,000. The API can read, resend and shorten those, but adding an entry means reaching 1,000 or fewer within that request.